# How to roll out the SSH and WSL keys of Claude Desktop v18.19841.1

Claude Desktop v18.19841.1 (2026-12-01) listed two boolean managed configuration keys for remote Code sessions. Each has an MDM name for plist or registry deployment and a JSON equivalent.

| MDM key | JSON path | Purpose |
| - | - | - |
| `sshHostProgramsPreinstalled` (Beta) | `codeSurface.sshHostProgramsPreinstalled` | Use preinstalled programs on SSH hosts |
| `codeSessionRetentionIncludeSshAndWsl` | `sessionRetention.codeIncludeSshAndWsl` | Delete idle SSH and WSL Code sessions |

1. **Prepare the SSH hosts first.** With `sshHostProgramsPreinstalled`, fill each host for each release before devices update to that release. Otherwise the devices cannot connect to the host.
2. **Deliver `sshHostProgramsPreinstalled` through device management.** The app ignores it in a local configuration file, from a bootstrap server and from the Admin Console. In Windows machine policy it hides all per-user policy. Some versions before v18.19841.1 already read the key.
3. **Update every device before `codeSessionRetentionIncludeSshAndWsl` goes into a device profile.** An older Linux version can refuse a profile that holds a key it does not know. An older Windows version refuses a profile made only of such keys. The settings made in Setup then stop applying too.
4. **Pair the retention keys.** `codeSessionRetentionIncludeSshAndWsl` is off unless it is `true`, and it has an effect only where `codeSessionRetentionDays` is set. Put both in the same configuration.
5. **Warn users before the retention key arrives.** A session that is already past the retention period plus 7 days can be deleted soon after the device receives the key, and the delete cannot be undone. Files on the SSH host and inside WSL stay where they are.